**Which plugins may record first-party analytics in Claude Code**

Only two kinds of plugin can record first-party analytics rows and marks through `$.telemetry` in Claude Code: those bundled with it, and installed ones the host treats as official, for instance ones from an official marketplace. Being installed by a person or listed by an administrator is not enough, and such a plugin gets a refusal that states a reason. The distinction is possible because the host labels each call with its originating plugin in `next.origin`, whose `tier`, `isOfficial` and `pluginId` are checked. That check is performed by the gate of the built-in `telemetry` mod.